On the same afternoon, two products at a real-estate listings firm lost access to web pages, but only one set off alarms. The listing summarizer, which calls the Messages API, began logging 400 errors. The neighborhood-research agent, which runs on Claude Managed Agents, received tool errors in place of page content.

Both symptoms match an admin turning off web fetch on the Claude Console's **Capabilities** page, a control announced on October 20, 2026. Its effect depended on the product:

- **Messages API:** a request that includes the web fetch tool fails with a 400 error.
- **Claude Managed Agents:** `web_fetch` calls in a session return an error result to the agent instead.

The developer should ask an organization admin to check platform.claude.com/settings/capabilities. If web fetch is meant to stay off, the summarizer has to stop including the tool in its requests.